With remote tool servers switched off company-wide, the developer of a print shop's quoting assistant starts rewriting each paper-stock lookup by hand as a separate Claude tool. The existing Model Context Protocol (MCP) tools can be kept instead.

The Claude Console setting **Allow access to the MCP connector** governs the beta MCP connector, which handles `mcp_servers` in Messages API requests. It doesn't affect MCP clients that you run yourself. The developer can manage the connection in the app and use the Anthropic SDK's client-side MCP helpers, which convert MCP types to Claude API types.

In Python 3.10 or later, the helpers come with the `mcp` extra:

```bash
pip install "anthropic[mcp]"
```

`async_mcp_tool(tool, mcp_client)` from `anthropic.lib.tools.mcp` converts each tool for `client.beta.messages.tool_runner()`, which executes tools automatically. The TypeScript, C#, Go, Java, PHP and Ruby SDKs also have helpers, while the Rust SDK has none.